`https://api.anthropic.com/v1/messages` is the Messages API endpoint of the Claude API. A request made without an SDK on API version `2026-10-21` carries three headers: `x-api-key` with the API key, `anthropic-version` with the version, and `content-type` set to `application/json`. The JSON body in this example names the model, sets `max_tokens` and supplies one user message:

```bash
curl https://api.anthropic.com/v1/messages \
  -H "x-api-key: $ANTHROPIC_API_KEY" \
  -H "anthropic-version: 2026-10-21" \
  -H "content-type: application/json" \
  -d '{
    "model": "claude-opus-5-6",
    "max_tokens": 1024,
    "messages": [{"role": "user", "content": "Hello, Claude"}]
  }'
```